**Worked example: a refactoring task with the Qodo plugin**

A developer is about to refactor a module in Claude Code and has the Qodo plugin installed and configured. The plugin links the session to Qodo's code quality platform.

She begins by running `/qodo-get-rules` to load the coding standards relevant to the task. Had she skipped the command, the qodo-get-rules skill is also built to trigger automatically during code generation and refactoring. The rules arrive with severity levels: error, warning, or recommendation. From these levels she can tell which rules are strict requirements and which are advisory, and she plans the refactor accordingly.

After the branch has a pull request and Qodo has reviewed it, she runs `/qodo-pr-resolver`. The qodo-pr-resolver skill pulls in Qodo's AI-generated review comments on that pull request. She wants to consider each issue separately, so she fixes them interactively, one by one. Batch mode, which fixes them all at once, was the alternative.

Suppose a second review round follows. Two safety features of qodo-pr-resolver are relevant at this stage. If the same finding appears in more than one round, automatic deduplication handles the repeat. If a fix would reverse a decision that was made earlier, oscillation prevention is the feature that detects it.